Beyond checking where a URL came from, Claude Platform's web fetch tool also looks at what the URL contains. When an address appears to include a credential, for example an API key or a password, Claude cannot fetch it. There is one exception: the fetch is allowed if that credential also appears in the system prompt or in the text of a user message. The rule is among the measures that minimize data exfiltration, and it leaves residual risk that developers should still weigh.